# Design note: an admin screen for Claude Tag Slack workspaces and bundle domains

This note plans two panels of an internal admin tool built on the Anthropic Rust SDK. Both rely on the beta Claude Tag organization resources under `client.beta().organization().claude_tag()`.

## Slack workspace panel

The table is filled by `slack_workspaces().list(SlackWorkspaceListParams)`, which calls `GET /v1/organizations/claude_tag/slack_workspaces` and returns `Page<BetaClaudeTagSlackWorkspace>`. Opening a row calls `retrieve(SlackWorkspaceRetrieveParams)`, a `GET` on `/v1/organizations/claude_tag/slack_workspaces/{id}`. Saving calls `update(SlackWorkspaceUpdateParams)`, a `POST` on the same path. Since both return `BetaClaudeTagSlackWorkspace`, one rendering function serves the opened row and the saved row. The panel has no add or remove button, because the accessor has no `create` or `delete`.

## Bundle domain panel

Domains belong to a bundle, so this panel goes through `bundles().domains()` and every path includes `{bundle_id}`. It needs the full set of controls.

On the collection path, `/v1/organizations/claude_tag/bundles/{bundle_id}/domains`, the table comes from `list(DomainListParams)`, a `GET` that returns `Page<BetaClaudeTagBundleDomain>`. The add button calls `create(DomainCreateParams)`, a `POST` that returns `BetaClaudeTagBundleDomain`.

On the item path, `/v1/organizations/claude_tag/bundles/{bundle_id}/domains/{domain_id}`, the detail view calls `retrieve(DomainRetrieveParams)` with `GET`, and the save button calls `update(DomainUpdateParams)` with `POST`. Each returns `BetaClaudeTagBundleDomain`. The remove button calls `delete(DomainDeleteParams)` with `DELETE`.

```rust
// params: DomainDeleteParams
client.beta().organization().claude_tag().bundles().domains().delete(params).await
```

Deletion returns `BetaClaudeTagDeletedBundleDomain`, a different type from `BetaClaudeTagBundleDomain`, so the remove action needs its own handler and cannot reuse the row renderer.